**Worked example: from one forecast to an automatic monthly refresh**

Priya, a finance analyst, follows Claude Academy's forecast scenarios use case in the Claude desktop app. Her financial driver model, a forecast calculated from underlying assumptions, sits in a folder on her laptop that Claude can access.

**The first run.** She has Claude load the latest actuals into the model and extend it four quarters ahead. Claude runs base, upside and downside scenarios, lists the assumptions changed in each, and writes a one-page plain-English memo for the leadership review.

**Capturing her standards.** Priya spends a few minutes telling Claude her scenario sensitivities and memo format. She then saves the work as a skill of her own:

```
Make what we've done in this task so far into a skill called /forecast-scenarios.
```

She reviews the skill and checks that it is saved, since she needs to save it herself if Claude hasn't. From then on it runs with her rules.

**Scheduling.** The re-forecast is due each month after actuals close, so she sets a weekly check for the new close. She could open Scheduled in the sidebar, but she asks Claude instead:

```
Set up a scheduled task for every Monday at 9am: if new actuals have closed, run /forecast-scenarios against them, write the updated model and scenarios to Planning / FY-forecast, and save the assumptions memo alongside.
```

When new actuals have closed, the skill rebases on them and refreshes all three scenarios.

**One condition.** Because the folder is on her own computer, Priya leaves the laptop on and awake with the Claude desktop app open on Monday mornings so that Claude can access it.